**Q: Experienced with the Claude Messages API, less so with batches. Which setting makes the server hand a declined batch item to a backup model?**

No such setting exists for Message Batches, the feature that runs many Messages API requests asynchronously. Server-side fallback, where the platform passes a refused request to another model for you, isn't available in batches. The rerouting is your code's job and happens after the batch has ended. Read through the results, gather the entries that a safety classifier declined (type `succeeded`, stop reason `refusal`), and send those requests to a different model yourself. A second batch containing only the refused items is one way to do it. Results omit the original request, so hold on to your prompts and match them by `custom_id`.